**The /format command example**

`format` is the example prompt (a pre-built instruction template on a Model Context Protocol server) in Claude Academy's Introduction to Model Context Protocol course. It runs as a command, `/format doc_id`. The user types `/` to see the available commands, selects `format` and supplies a document ID. Claude then follows the pre-built prompt to read the document and reformat it, returning clean markdown with proper headers, lists and formatting.